**Deep-linking from an MCP App into a native app**

To send users from an MCP App in Claude straight into a native mobile or desktop app with a URL like `example-app://open/project/123`, a directory connector allowlists the scheme itself, which then covers every URL using `example-app:`. One exception applies: links of this kind aren't opened by Claude Desktop. The entry that does this is a custom URI scheme, typed as `example-app:` or `example-app` in **Allowed link URIs**.